A city parks department's developer counts his outgoing requests carefully and is sure that the tool is well under its allowance. Still, adding Claude to the Slack channel for a community garden returns `429`.

The limit may not be Anthropic's. A `429` from the Claude Tag API, which is in beta for Claude Enterprise organizations, has two possible origins. The organization may be over one of the Claude Tag API rate limits, or Slack may have limited the channel lookup that a setup request performs. A local request counter therefore can't rule the status out for setup requests.

The handling is identical in both cases, so the tool doesn't need to tell them apart. It reads the `retry-after` response header, waits that number of seconds, and then resends the request.